# Rollout Memo: One Chat Service on Amazon Bedrock and Google Cloud

Our chat service is about to run from an AWS account that has used Claude for a long time and from a Google Cloud project created for this launch. The two can react differently to the same history bug.

**Background.** Nine models have preserved thinking: Claude Fable 5.2, Claude Mythos 5.2, Claude Fable 5.1, Claude Mythos 5.1, Claude Opus 5.6, Claude Opus 5.5, Claude Sonnet 5.6, Claude Sonnet 5.5, and Claude Haiku 5.5. On the Claude API and some cloud platforms, they run a prefix check, which fails when `system`, `tools`, or an earlier message changed after Claude produced a thinking block.

**Our exposure.** We call Claude Haiku 5.5 without `prefix_mismatch_behavior`. In that configuration Haiku 5.5, like Fable 5.1, Opus 5.5, and Sonnet 5.5, has two possible outcomes: rejection with a 400 error, or no error. In the second, the failing blocks are passed to the model as ordinary billed input, and Claude relies on reasoning about content that is no longer the same.

**The date that matters.** For those four models, the 400 error applies to AWS accounts whose first use of any Claude model on Amazon Bedrock fell on or after August 31, 2026. The same cutoff holds for projects on Claude Models on Google Cloud (Google managed). Our new project falls under the error. Our AWS account started earlier, so it can get either outcome.

**Options.** An append-only integration, which resends history unchanged and adds updates at the end, doesn't cause failures. Setting `prefix_mismatch_behavior` (beta header `thinking-binding-controls-2026-08-01`) to `"error"` on every request makes each failure a 400 error to catch. With neither, the service has to catch the error and also watch for failing thinking that reached Claude.